The Claude Sonnet 4.5 System Card, located at https://www.anthropic.com/claude-sonnet-4-5-system-card, is the Anthropic document with detailed documentation of Claude Sonnet 4.5. Version 4.6 has a document of its own, the Claude Sonnet 4.6 System Card, located at https://www.anthropic.com/claude-sonnet-4-6-system-card. Both links write the version with a hyphen in place of the dot, so a single digit tells them apart.